`skillOverrides` is a Claude Code settings entry that can limit who starts `/code-review`. Setting `code-review` to `user-invocable-only` stops both Claude and scheduled tasks from starting the review, while the command stays available for you to type. Add the entry to a settings file such as `~/.claude/settings.json`:

```json
{
  "skillOverrides": {
    "code-review": "user-invocable-only"
  }
}
```